To explain why a proposal is urgent, a platform engineer named Diego drafts a slide for a Model Context Protocol (MCP) meeting. It shows his company's launch date for a new product, the regions it will target and the customers it is aimed at.

That slide conflicts with the MCP Antitrust Policy. In Project Meetings, defined as project-related or sponsored meetings, conference calls or other forums, participants must not, in fact or appearance, discuss or exchange information on individual companies' plans for the design, characteristics, production, distribution, marketing or introduction dates of particular products. Proposed territories or customers are included in that ban. Confidential or otherwise sensitive business plans or strategy are off limits as well. Diego removes the date, the regions and the customers, and argues for the proposal without his company's plans.